**Practice post-incident review: an empty status panel in a Claude API agent**

This review describes an imagined incident, written as a training exercise.

*What happened.* A team ran a research agent on the Claude API with thinking turned on. Its interface had a status panel fed by progress updates, a kind of block that belongs to Claude's thinking feature. After the team routed some traffic to a second Claude model, the panel stayed blank for those requests. On a few other requests the response ended early and the panel kept waiting for more.

*First gap: support was assumed.* Progress updates come only from the models that write them. Nobody had checked whether the second model was one of those. Where these blocks sit in a response and how they stream are both defined, but that helps only when the model produces them.

*Second gap: one request body served two models.* The team sent an identical `thinking` value to both models and expected identical handling. The Claude API makes no such promise, since each model defines what it does with each value.

*Third gap: every response was expected to finish.* A response can stop early. Anthropic treats handling that case as part of working with progress updates, and the panel had no code path for it.

*Actions.*

1. Before routing to any Claude model, record four things for it: how it handles each `thinking` value, which earlier thinking blocks it keeps, whether it writes progress updates, and whether it supports extended thinking. All four are specified model by model.
2. Hide the status panel for a model that writes no progress updates.
3. Add handling for early stops that follows Anthropic's guidance for progress updates, and cover it with a test.